**What a preserved-thinking replay costs**

Real money is spent when captured conversations are replayed through the Claude API's `/v1/messages`, since each request is billed. The estimate multiplies request count by input size at current rates, which should be fetched fresh. Output can stay very short: on models with preserved thinking, such as Sonnet 5.5+, the API decides whether a thinking block matches its history before generating any token. For that reason the Python replay script `drop_block_probe.py` applies a default cap of 16 to `max_tokens`.